An IT lead is letting a nightly batch job sign in with its external identity token. She needs to decide who the job will be once it is inside her Anthropic organization.

In the Claude API, a federation rule exchanges a verified external JWT for an OAuth access token, and the rule's `target` object names the identity that minted tokens act as. Currently that is always a service account. In a request to `POST /v1/organizations/federation_rules` she writes:

```json
"target": {
  "service_account_id": "svac_01SDCCSbTxrXDpWc1phhtcfK",
  "type": "service_account"
}
```

`service_account_id` is the account's tagged ID, beginning with `svac_`. The account must already exist in the same organization, or creation fails with 400. Workspace membership is not checked at creation, but token exchange is rejected unless the service account is a member of the workspace; it is implicitly a member of the default workspace. The optional `service_account_name` is ignored on writes.